A developer at an e-learning company is writing alert messages for a job that verifies Claude Platform access events, and he needs to know what a pass or failure means.

With the Access Transparency transparency log (beta), a pass proves specific things. The leaf fields of an event he holds, meaning the fields serialized into its log entry, match what Anthropic committed byte for byte. Entries can only be appended, so no event can be slipped into history he has already verified. Failure has defined causes as well. Verification against a checkpoint he holds, the signed statement committing to the log so far, fails if a committed event is later deleted or rewritten in the log. It also fails if he is served a history different from the one served before. His alert text can name these cases as possible causes.